Message counts per member for the new unified Claude experience are in the Enterprise analytics dashboard, on the Overview page, in the See all members table under the "Messages in Chat and Cowork unified" column. For activity and cost, an admin can open the Total spend, Spend by model, Active users, or Active members chart and pick "Chat and Cowork unified." Two cards, Top skills and Top connectors, leave the unified experience out for now.